# Subagent lifecycle inputs in the Python Agent SDK

A hook in the Python Agent SDK (`claude-agent-sdk`) is a callback that receives a dictionary of input data when a named event fires. Two events concern subagents: `SubagentStart` and `SubagentStop`. Both input types extend `BaseHookInput`, so both carry `session_id`, `transcript_path` and `cwd`, along with the optional `permission_mode`, `prompt_id` and `effort`.

`SubagentStartHookInput` is the smaller of the two. On top of the base fields it has just three entries: `hook_event_name`, which is always `"SubagentStart"`; `agent_id`, the subagent's unique identifier; and `agent_type`, the subagent's type.

`SubagentStopHookInput` carries more:

```python
class SubagentStopHookInput(BaseHookInput):
    hook_event_name: Literal["SubagentStop"]
    stop_hook_active: bool
    agent_id: str
    agent_transcript_path: str
    agent_type: str
    last_assistant_message: NotRequired[str]
    background_tasks: NotRequired[list[BackgroundTaskSummary]]
    session_crons: NotRequired[list[SessionCronSummary]]
```

The first five fields are always present. `agent_transcript_path` points to the subagent's own transcript file, and the start input has no such field. `stop_hook_active` is a boolean that is `True` when the subagent is already continuing because of a stop hook.

The last three fields may be missing, and they describe different things. `last_assistant_message` concerns the subagent and holds the text of its final message. `background_tasks` and `session_crons` concern the parent session: the first lists that session's in-flight background work, and the second lists its session-scoped scheduled tasks. Code that reads these two lists as the subagent's own work would attribute them to the wrong owner.